# One required report, two ways to attach it

A language school runs its scheduling agent in Python and its student-facing assistant in Node. Both let Claude work in a web browser, and the Node developer is looking for the method that his Python colleague overrode to describe the open tabs.

That description is the state report, which every driver for the browser toolset class (beta, Python and TypeScript SDKs) must supply. Both drivers extend `BetaAbstractBrowserToolset20260801`, but the wiring differs. Below, `backend` is your own browser automation wrapper.

Python defines a method on the subclass:

```python
def _browser_state(self, context: BetaToolsetCallContext) -> BetaBrowserState:
    ...  # build tabs and state_changes from self.backend
```

TypeScript hands a `browserState` function to `super()` in the constructor:

```typescript
super({
  ...options,
  browserState: () => ({
    tabs: backend.tabs().map((tab) => ({
      tab_id: tab.id,
      title: tab.title,
      url: tab.url,
      active: tab.id === backend.active
    })),
    state_changes: backend.drainChanges()
  })
});
```